**Q: I set up Zoom S2S OAuth and assumed I'd refresh the token every hour like with user logins. I must be missing the refresh token in the response somewhere?**

There isn't one to find. According to the oauth skill of the partner-built Zoom plugin in Anthropic's knowledge-work-plugins repository, Zoom's S2S (server-to-server) OAuth flow issues a 1-hour access token and no refresh token. The Chatbot flow behaves the same way.

For both flows the skill's strategy is to request a new token before the current one expires. It explicitly warns against trying to "refresh", because no refresh token exists. Refresh tokens belong to User OAuth and Device Flow.